**Why does my Inference hooks block message stop mid-sentence?**

*Testing denials on Claude Enterprise. My AI security server returned three paragraphs explaining the block, and the test user saw only the start. Also a bit surprised they saw it at all.*

Both things are expected. The `deny_reason` text your server returns is exactly what the end user sees when their request is blocked, and it is truncated at 500 characters. Three paragraphs will usually run past that limit, so the ending gets cut. Trim the message to fit in 500 characters and use them to tell the user what to change. Longer detail can stay in your own verdict record, stored with the verdict's `reference_id`, which also appears on the denial's `inference_hooks_request_denied` activity in the Activity Feed.